Before a large release, Oskar asks Claude Code for a cloud review of a sprawling branch. On earlier attempts the review was still working when Claude Code stopped waiting after half an hour, so he had taken to splitting his changes just to fit the window.

Claude Code 2.1.260, released September 3, 2026, gave long-running cloud reviews more time. The wait went from 30 minutes to up to 45 minutes. The improvement covered both ways of starting a review: the slash command `/ultrareview` inside a session, and the command-line form:

```
claude ultrareview
```

Oskar should confirm with `claude --version` that he has 2.1.260 or later and then run the review on the whole branch. The wait is still bounded, since 45 minutes was the new upper limit.